Claude filters a connected inbox better when the search request is specific. A vague instruction such as "find important emails" gives it little to work with. Stronger requests name the sender group or topic, for example "emails from speakers about their session needs" or "customer emails mentioning billing issues in the last week." The more context the user provides about what matters, the better Claude can pick out the relevant messages.